# A hook that went silent after adding a filter

Leila, a data scientist, had a Claude Code `Stop` hook working fine. She then added `"if": "Bash(git *)"` to its handler, hoping it would run only after turns involving git. Since then it has never run.

The cause is the event. The `if` field, which narrows a hook by tool name and arguments using permission rule syntax, works on six events only:

- `PreToolUse`
- `PostToolUse`
- `PostToolUseFailure`
- `PermissionRequest`
- `PermissionDenied`
- `PreSkillShellCommand`

Placing `if` on any other event does not cause it to be ignored; the hook doesn't run at all. `Stop` is outside the list, which explains the silence. Leila can delete `if` to restore her `Stop` hook, or move the logic to a supported event such as `PostToolUse` with a `Bash` matcher, where `Bash(git *)` takes effect.